A customer-support platform's nightly job reports zero Claude usage for one team, with no error in the logs. Someone had mistyped the team's workspace ID in a config file, and the old job used to fail loudly on that kind of mistake.

The old behavior belonged to the legacy Usage and Cost API, which returned an error for an unknown API key ID or workspace ID. In the Usage and Cost Analytics API (in beta), an unknown ID simply matches nothing. A misspelled name in the `models[]` filter behaves the same way.

An empty result therefore doesn't prove zero usage. The job can check its configured IDs against the List API Keys and List Workspaces endpoints, or the Claude Console, before trusting a zero. Each filter list takes up to 100 values, which also matters if the job passes many IDs in one request.